MCP Memory is a plugin listed in the Claude marketplace on claude.com. Its maker is Mnemoverse, whose contact address on the listing is hello@mnemoverse.com. The plugin carries the Verified developer tier, a label given to plugins that come from developers whose identity Anthropic has verified. The listing page includes an "Add to Claude" link.